# Nightly jobs that run on one employee's credentials

At a logistics startup, the nightly route-summary job calls Claude with credentials tied to Marek's account. His manager wants the job to have an identity of its own.

A service account fits: it is a non-human member of a Claude Console organization, and credentials issued to it don't depend on an employee's account. An organization admin creates one through the Admin API with the Python SDK (`anthropic>=1.1.0`):

```python
service_account = client.beta.organization.service_accounts.create(
    name="nightly-routes",
    description="Nightly route summary job",
)
```

The client must hold an `org:admin` OAuth token, obtained with `ant auth login --profile admin --scope org:admin` and loaded with `profile="admin"`. An Admin API key is rejected. The `name` is a slug of lowercase letters, digits and hyphens, unique in the organization. In the Claude Cookbook example, which passed only a name and description, the returned ID began with `svac_` and `organization_role` was `developer`.